**One festival planner, three kinds of help**

"Do I have to pick one?" asks a developer whose music-festival planning assistant needs three things: a staging specialist to question repeatedly, a background check of 200 vendor applications, and a second opinion on the final timetable.

In Claude Managed Agents (beta), a single agent can have all three when its `multiagent` block uses the `multiagent_20261001` type. Subagents are agents that it delegates tasks to and whose reports it reads, which suits the staging questions. A dynamic workflow is a program that it writes to run many agents in the background, which suits the vendor check. An advisor is a model that it consults while doing the work itself, which suits the timetable.

Each approach can be turned on or off independently. Amazon Bedrock lacks this type and advisor models; it takes only `coordinator`.